**Q: Where does Claude Code look for my AWS credentials on Claude Platform on AWS? Do I have to paste them into some Claude-specific file?**

There is no Claude-specific credential file for this method. With SigV4 authentication, Claude Code signs each request to Claude Platform on AWS using the standard AWS credential chain, meaning the usual set of places AWS tooling checks. That chain covers environment variables, shared credentials in `~/.aws/credentials`, IAM roles, AWS SSO sessions, and any other source the AWS SDK supports. One exception matters: when a workspace API key is set in `ANTHROPIC_AWS_API_KEY`, it takes precedence over SigV4, and Claude Code ignores the AWS credentials in your environment.